Tidying an AWS account after a hackathon, an organizer finds a key that a team used for its campsite-packing-list app. The event ended weeks ago and she assumes the key has lapsed by now.

It may still work. The key is a long-term Amazon Bedrock API key, a bearer token that calls Claude in Amazon Bedrock without request signing. A long-term key stays valid until its expiration date, and one that has no expiration date never expires. It belongs to an IAM user and carries that user's permissions, so the IAM user is where she looks to see what the key allows.

AWS recommends long-term keys only for exploration, which describes a hackathon. If the team keeps the app running, the recommended route to secure, long-lived access is a Bedrock service role with AWS-managed keys.